Exclusions in a SEP-2484 traceability file, the YAML mapping of a SEP's requirements to conformance checks, come in two kinds under this Model Context Protocol (MCP) proposal created 2026-03-27. A framework gap is behavior that can be observed but that the conformance framework cannot express yet; its row should link a tracking `issue`. A not-protocol-observable requirement governs client rendering, implementation internals or similar matters and needs only the `excluded` reason.

```yaml
  - text: "MUST retry on 503"
    excluded: "Requires fault injection; not currently supported by framework"
    issue: https://github.com/modelcontextprotocol/conformance/issues/N
```